**When the Claude Approvals check can pass with no human review**

A pull request can pass the **Claude Approvals** check without any person reviewing it when Claude itself is counted as a required account. Two conditions in `.claude/approvals.yml` allow this together. All the verdicts that apply must say `claude: approves`, and a set under `seats` must draw from a people list that contains Claude. The items `bot:claude`, `bots` and `everyone` each bring Claude into a set's `from` list:

```yaml
verdict: { claude: approves, seats: [{ count: 1, from: bot:claude }] }
```